**My understanding is that if the first draft from the Constant Contact app in Claude misses the mark, I can just tell it what's wrong in the chat and look again. Is that right?**

Yes, that is how Constant Contact's listing in the Claude marketplace describes revision. When the draft email isn't quite right, you give feedback in chat, make edits, and preview again. The listing presents this as a cycle that you repeat until the email is, in its words, "exactly what you want." As an example, you could say that the opening paragraph is too long, make the edit, and then check a new preview. Sending is a separate, later step, which you take once you are ready.